The on-demand compaction summarizer (Claude API beta `compact-2026-09-04`) reads the entire conversation it is given, including earlier thinking. This holds whether the request uses the server's summarization prompt or custom `instructions`. Threshold compaction, a separate form of compaction, behaves differently in one case: with custom instructions on models with preserved thinking, it leaves earlier thinking out.